`CLAUDE-SECURITY-RESULTS.jsonl` and `CLAUDE-SECURITY-RESULTS.sarif` hold the findings of a Claude Security plugin scan in Claude Code in machine-readable form. The JSONL file has one JSON object per line. The SARIF file is a SARIF 2.1.0 log for GitHub code scanning, IDE SARIF viewers and other tooling that speaks the standard. Both files carry a `claudeSecurityPluginFindingId`, an identifier designed to stay the same from scan to scan so that tooling can tell a known finding from a new one.